**The Skills API on the Claude Developer Platform**

The Skills API, made up of the `/v1/skills` endpoints, is how skills (custom instructions in a SKILL.md file) are uploaded on the Claude Developer Platform. Anthropic's November 19, 2025 guide to creating Skills shows a POST request that includes the required beta header `anthropic-beta: skills-2025-10-02` and sends `display_title` and `files[]` as form fields:

```
curl -X POST "https://api.anthropic.com/v1/skills" \
  -H "x-api-key: $ANTHROPIC_API_KEY" \
  -H "anthropic-version: 2023-06-01" \
  -H "anthropic-beta: skills-2025-10-02" \
  -F "display_title=My Skill Name" \
  -F "files[]=@my-skill/SKILL.md;filename=my-skill/SKILL.md"
```